# Three label reasons that are easy to misread

A museum is digitizing its archive, and staff upload decades of Office documents to Claude. The developer of the upload filter made three guesses: one signal catches all locked files, old files never show a classification, and "too large" calls for a higher upload limit.

The filter uses Inference hooks (Claude Enterprise only), with file checks (beta) delivering file frames for an allow or deny verdict. When `sensitivity_labels.type` is `unreadable`, the `reason` corrects each guess:

- `encrypted` marks an encrypted or rights-protected file, but some such files don't give this reason, so it isn't a complete detector.
- `legacy_binary` marks an older binary Office format where no Microsoft Purview label could be read. An old file whose label is readable reports `found`.
- `too_large` means the label data, or the structure holding it, takes more than the read allows. The organization's file size limit is unrelated.